**Why a Claude Code session may end with nothing saved**

You might finish a Claude Code session and find that Claude recorded no new notes. That is normal, because Claude saves information only after deciding it would help in a later conversation. A debugging fix, a file path, or the project's architecture won't be stored, since Claude can work those out from the codebase. A rule already written in one of your CLAUDE.md files won't be duplicated either. These limits describe auto memory, the feature through which Claude takes its own notes.